To compare guitar amplifiers, a music shop's shopping agent delegates parts of the job to itself as a subagent. The developer has been trying to maintain a second set of site rules for that delegated work and cannot find where to put them.

No second set exists. In Claude Managed Agents (beta, header `managed-agents-2026-04-01`), the `predefined_agents` list of `subagents` can hold this entry:

```json
{"type": "self"}
```

That entry has no web settings of its own. It follows the current settings of the session's agent, so the `allowed_domains` or `blocked_domains` on the agent's `web_search` and `web_fetch` entries, along with `max_content_tokens` and `user_location`, are the only place to configure. Because it tracks current values, updating the tools of an idle session reaches these threads too, starting from their next turn.